With the `read:analytics` scope and the Claude Enterprise Analytics API turned on, an organization can pull IDs for the beta project tag endpoints from activity data. A claude.ai project is listed when it had activity in the period asked for, and for a classic project that activity is chat activity. The ID arrives in `project_id`. The operation depends on the kind of project: Get Chat Project Usage for classic ones, and `GET /v1/organizations/analytics/projects` for those in the new projects experience.